**Briefing: what limits the Agility CMS MCP server**

*Subject.* The Agility CMS connector in the Claude marketplace is an MCP server, a set of tools through which an AI assistant works in a user's Agility CMS instances. Some of those tools change or remove things. Its content and page tools include `delete_content_item`, `delete_page`, `reorder_page_modules`, `manage_content_workflow` and `manage_page_workflow`, alongside the retrieval tools `get_content_item` and `get_content_items`. The listing describes two layers of control over this access.

*First layer: account permissions.* Authentication uses OAuth 2.0 against the Agility account that the user already has. The server takes on that account's permissions and nothing more. In the listing's words, "Read-only users stay read-only." The server cannot escalate access past what the account grants.

*Second layer: gates on destructive actions.* The listing states that destructive actions are gated, and the gate differs by action:

| Action | What is required |
|---|---|
| Publish | Explicit confirmation |
| Unpublish | Explicit confirmation |
| Delete | Typing DELETE |

*A condition on the second layer.* Where the prompts appear depends on the client. On clients that support MCP elicitation, the confirmation prompts render in the user's own UI, so the AI assistant cannot satisfy them on its own. The listing ties that protection to elicitation support, which makes it a feature worth checking in the client a team uses.

*How the layers combine.* Permissions decide whether an action is available to the user at all. The gates then require a confirmation before an allowed publish, unpublish or delete goes ahead.